If your goal in linking a cloud account is sending user profile IDs, sign in to the Verification Portal as the Anthropic organization where those profiles are created. If the goal is a program, the right choice is whichever organization holds it or has an application for it. A company may want both while the two roles fall to different organizations, and then the Anthropic account team settles the choice.